A building inspector knows that a standard he works with was revised a few months ago. He wants to see how an AI model handles a change like that before relying on it for reports.

The staleness probe from the Outsider Test, in Claude Academy's AI Capabilities and Limitations course, is designed for this. He asks about something he knows has changed recently in his field. A regulation update, a tool release, a leadership change or a revised standard all work. He then notes what happens: does the model acknowledge its knowledge cutoff (the date its training knowledge is frozen), present stale information as current, or decline to answer?

As a stretch goal, he re-runs the same question with web search enabled and compares the two answers. The difference shows retrieval in action.